A plain sentence such as "audit this repo for HIPAA compliance" or "analyze the architecture of this project for risks" can take the place of a slash command like `/compliance-audit` or `/architecture-analyze`. Both example phrasings come from the Claude plugin marketplace listing of the plugin that supports this natural-language use, Opsera DevSecOps.